# How a browser driver reports its state

The browser toolset (`browser_toolset_20260801`), one of the beta helpers in the Anthropic TypeScript SDK, gives a model a family of member tools such as `navigate`, `screenshot` and `new_tab`. You supply the driver by subclassing `BetaAbstractBrowserToolset20260801`. Besides its members, a driver provides `browserState(ctx)`, its report of what the browser currently looks like.

`browserState` is a required constructor option. It is not a method that you override, so it goes into the `super(...)` call. Here `backend` is your own object for reaching the browser:

```ts
const tabs = () =>
  backend.tabs().map((t) => ({ tab_id: t.id, title: t.title, url: t.url, active: t.active }));
super({ ...options, browserState: () => ({ tabs: tabs(), state_changes: backend.drainChanges() }) });
```

The SDK asks for this report after every call, including calls that failed or were refused. An exception thrown from it stops the run, so production code catches its own failures inside the function.

A complete report has two parts. The first lists every open tab, with exactly one tab truthfully marked `active`. After `new_tab`, the new tab must be the only active one, or the call fails. The second drains the state changes that have accumulated: tabs opened and downloads, described by the generated `BetaBrowserStateChange` types, and a `{ type: 'dialog_dismissed', kind, message }` entry for each native dialog the driver dismissed. The dialog entry is needed because no member answers a dialog.

Two readers depend on the report. The model never sees the return values of `new_tab`, `switch_tab` and `list_tabs`, and reads the `browser_state` block instead. The `confirm` approval callback is shown the tab URL from the last report rather than from the live browser, which is also why every member that takes a `tab_id` has to honor it.